**The Ticketmaster plugin in the Claude marketplace**

Among the plugins listed in the Claude marketplace on claude.com is one named Ticketmaster. Its listing carries a short tagline, "Search Ticketmaster For Events And View Tickets", which names two activities: searching for events and looking at tickets. An "Add to Claude" link on the listing page is the way to add the plugin, and that link opens in a new tab.

The listing also describes the Ticketmaster app in a single sentence. It says that the app "puts the world of live entertainment in your hands" and makes it easy to discover upcoming concerts, sports games and theatrical productions. In the same sentence it claims that the app helps people find events they love and secure their seats "in just a few taps". These statements about ease and speed are the listing's own description of the app.

Under the heading "Tools", the listing names the two tools that the plugin provides. One is `find_tickets` and the other is `unified_search`. Both names are written in lowercase with an underscore between the words. Taken together, the Ticketmaster entry consists of a tagline about searching events and viewing tickets, a description that covers three kinds of live entertainment, a link for adding the plugin to Claude, and a pair of named tools.